**Decision guide: picking a lesson in the Claude Academy tool use course**

"Tool use with the Messages API" is a course on Claude Academy (academy.claude.com). It sorts its lessons into reliable calls, parallel and streamed tool calls, tools Anthropic provides, costs of tool-heavy requests, and a final quiz with next steps. This guide covers the second and third groups, which hold five lessons between them.

**If the concern is waiting time**, look under "Parallel and streamed tool calls". The two lessons there target different complaints:

- When latency is too high, choose "Parallel tool calling: Cut the latency". The course offers parallel tool calling as a way to reduce latency.
- When the loading spinner freezes, choose "Streaming tool calls: No more frozen spinners". Streaming the tool calls is the answer that this lesson puts forward.

**If the concern is a capability that Claude needs**, look under "Tools Anthropic provides". Three tools have a lesson each:

- For Claude to run code that it has written itself, the tool is code execution, and the lesson is "Code execution: Claude runs the code it writes".
- For answers drawn from trusted websites, the tool is web search, and the lesson is "Web search: Answers from the sites you trust".
- For automating a desktop application that offers no API, the tool is computer use, and the lesson is "Computer use: Automate desktop software with no API".

A need that matches neither group may belong to one of the others: getting dependable calls is the subject of "Reliable calls", and spending is the subject of "Costs of tool-heavy requests".